# Code review: a model policy placed in Claude Code project settings

A teammate proposed these project settings for Claude Code, with the stated aim of allowing all Sonnet and Opus models except Opus 5.5, and asked about adding an Amazon Bedrock Mantle model ID later.

```json
{
  "availableModels": ["sonnet", "claude-sonnet-4-5", "opus"],
  "deniedModels": ["claude-opus-5-5"]
}
```

**`deniedModels` is in the wrong place.** Claude Code reads `deniedModels` and `availableModelsMatch` only from managed settings and ignores them elsewhere, with a warning. Move the key. Both keys need v2.1.283 or later, and older versions ignore them, so add `requiredMinimumVersion` to stop those versions from starting.

**This allowlist may never take effect as written.** If the managed settings that Claude Code applies define `availableModels`, only that list counts, unless a host platform replaces it. If they don't, this list is concatenated with those from user and local settings and deduplicated. Versions before v2.1.175 merged entries from lower-precedence scopes into the managed list.

**The `sonnet` entry is cancelled.** A family wildcard is disabled when the effective list also holds a specific model from that family, whether a version prefix or a full model ID. Here users could select only the IDs that `claude-sonnet-4-5` matches. Remove that entry to allow every Sonnet model.

**On the Mantle ID.** Entries starting with `anthropic.` appear in the `/model` picker as custom options, and with the Amazon Bedrock Mantle endpoint enabled, those in Mantle format are routed there. The picker remains limited to listed entries. Because a Mantle ID embeds a family name, it counts as specific and disables that family's wildcard, so list the version prefixes or full IDs that should stay selectable beside it.